`liquid-chromatography/REC/2023/09/liquid-chromatography.schema.json` is the Allotrope Simple Model (ASM) schema that the instrument-data-to-allotrope skill gives for chromatography. The skill, which belongs to Anthropic's bio-research plugin, names five key fields for it in its schema overview. `retention-time` is in minutes, three fields describe peaks (`peak-area`, `peak-height` and `peak-width`), and the fifth is `chromatogram-data-cube`.